A corporate trainer is recording a month of tutorial videos and has asked colleagues to keep Claude Desktop on one version so the screens match. The company is on the Enterprise plan and runs no device management tool.

An owner can turn off "Auto-updates" in Organization settings > Capabilities (beta, Claude Desktop 4.29.0 or later). Claude Desktop then stops checking for and downloading updates. This doesn't lock the version: users can still update from the app menu, and an update that was already downloaded still installs. The trainer should still ask colleagues to leave the menu option alone.

The setting follows the account, so it doesn't apply to a personal account. If a policy on a computer sets the matching key, the policy wins on that computer even when it's less strict, and for Auto-updates `autoUpdaterEnforcementHours` counts as a matching key too.